An enablement lead at a software reseller wants a chart of where staff start their Claude cloud sessions. Her developer wrote a strict lookup that crashes on any value it does not know.

The field to chart is `product_surface`, returned for each session by the Compliance API's `GET /v1/compliance/apps/sessions/remote`. It names the Claude product the session was created from:

- `cowork_remote`: Cowork sessions started on claude.ai web or mobile
- `claude_tag`: Claude Tag sessions started in Slack
- `claude_in_slack_legacy`: sessions of the earlier Claude in Slack app
- `claude_projects`: sessions of a project whose `is_coordinated` is true

More values will appear as other surfaces launch, so an unrecognized value belongs in an "unclassified" bucket and is not an error. The field is null for sessions created before it was recorded, for surfaces that do not stamp it, and for unrecognized tag values.